**One statement for everything, and one action that ignores it**

At startup, a restaurant chain's menu-translation job lists the workspaces in its Claude Platform on AWS account. To keep the IAM policy tidy, the developer put every action in one Allow statement scoped to a workspace ARN, the AWS identifier for a workspace. Inference works, but the listing permission doesn't take effect.

`aws-external-anthropic:ListWorkspaces` is account-scoped, and specifying a workspace ARN on an account-scoped action has no effect. It belongs in its own Allow statement with `"Resource": "*"`:

```json
[
  {
    "Effect": "Allow",
    "Action": [
      "aws-external-anthropic:CreateInference",
      "aws-external-anthropic:GetWorkspace"
    ],
    "Resource": "arn:aws:aws-external-anthropic:*:*:workspace/*"
  },
  {
    "Effect": "Allow",
    "Action": ["aws-external-anthropic:ListWorkspaces", "sts:TagGetWebIdentityToken"],
    "Resource": "*"
  }
]
```

`GetWorkspace` stays with the workspace ARN. These two statements are an excerpt; the full policy must also allow `sts:GetWebIdentityToken`.